Code that displays plugin descriptions from the Claude Plugins API should not assume a 500-character maximum. That cap governs an uploaded manifest's `description`, and text a manifest takes from a `SKILL.md` is truncated to it. The response can be longer: if the manifest's description matches the opening 500 characters of exactly one distinct skill `description` listed in `components` (the version's contents), that skill's description is substituted. This substitution happens in `description` on the `PluginVersion` from Create Plugin Version, available to Claude Enterprise organizations but not Claude Console or HIPAA-readiness ones.